**What refuses a mod, its answer or its call in Claude Code**

When Claude Code turns away a mod (a plugin's hooks module), overrules an answer from one of its hooks, or rejects a call it makes such as `$.env.set` or `$.tool.register`, the refusal can come from the built-in guard. Read the wording closely, because some of these messages name an option, for example `allowManagedModsOnly`. That option is set by your organization's administrator, who can use it to change the rule. Other guard messages name no option.